**If I break one of the rules for keeping thinking through compaction, does the Claude API reject my compaction block?**

No. Later requests that include the compaction block still have it accepted. The part that fails is the kept thinking, meaning the thinking blocks in turns that follow the block, and it fails on the first later request that sends it.

Trouble can also surface earlier. On models with preserved thinking, such as claude-sonnet-5-5, the prefix check compares thinking blocks with the conversation that produced them, and the compaction request runs this check on any thinking blocks it carries. A changed `system`, changed `tools` or an edited message can therefore fail the compaction request itself. The `prefix_mismatch_behavior` setting governs what happens on such a failure. Compaction is in beta under `compact-2026-09-04`.